**Database clients and certificate checks in proxied Claude Code sessions**

Two kinds of tools run into trouble in self-hosted Claude Code sessions whose traffic is proxied. Programs that open their own connections, including database clients and anything that disregards the session's proxy settings, are stopped by the runner egress rule, which restricts where sessions can connect. Tools that bring their own trust store must have the proxy's certificate authorities (CAs) added, because HTTPS is decrypted on the way through. Both follow from running the self-hosted Agent Proxy, a public beta feature.